**Unread text between tool calls**

Some Claude API agents run with no one watching the notes they write between one tool call and the next. Those notes still take time to generate. They may also be doing work, helping the model stay on course through a long task, so removing them can lower quality. The change to try, with both speed and quality measured, is an instruction to write no commentary between tool calls.